Enforcing an allow or deny in Claude Code is the job of the permission system rather than of a hook. The reason lies in how hooks are narrowed by arguments: some Bash input cannot be broken into subcommands, and in that case Claude Code sets the pattern aside and runs the hook. This fallback belongs to the handler's `if` field, the filter that takes patterns like `Bash(git *)` in permission rule syntax but offers only best-effort matching.